A developer who maintains a recipe-suggestion app on the Claude API watches the bill climb each month. She has an individual account and no way to pull spending reports, so she assumes she can't find out where the money goes.

Measured numbers normally come from the Usage and Cost Analytics API, but individual accounts have no credential for it. The fallback is to estimate the cost profile by reading the code that builds each request. She notes the size of the system prompt and tool schemas, any inlined reference material, loop depth, `max_tokens`, the model and `effort`, and whether `cache_control` breakpoints exist. The same fallback applies to traffic on a cloud platform that the reports do not cover.

A team that has the reports still gains from this read, because the code holds structural facts that a usage report cannot show.